An event-ticketing assistant sends all Claude traffic from one Google Cloud project, the one where the vendor saved its own storage bucket. A concert promoter now supplies its own bucket and key, and the backend lead assumes that the same project can keep sending the promoter's calls.

It shouldn't. With Enterprise Frontier Safeguards (EFS, in beta) on Claude Models on Google Cloud (Google managed), an end customer who holds their own key and bucket can't be served from the project where the platform saved its bucket. The vendor asks its Anthropic account team to set up the projects that send the promoter's Messages API requests. Those projects have two requirements: no EFS bucket is set on them, and no other organization uses them for EFS. If either is broken, the requests might fail, or the promoter's data might never reach its bucket.